A contractor named Tomás has inherited a language migration halfway through planning. He wants to start building the harness that will compare old and new code, and he needs to know what to gather first.

In the Claude Code Migration Kit, that harness is called the judge, and the prompt that builds it is `prompts/00b-judge-setup.md`. It has two prerequisites. The first is a signed-off feasibility verdict. The second is the test census from the feasibility report's call #3, which records which tests hit the public surface and which import internals.

Tomás also has two placeholders to fill in before using the prompt:

```
[target language]
[reviewer model]
```

He does not pick the reviewer model himself at this point. It comes from the Model plan that was signed off at the feasibility gate.